`events/stream` is the method behind the push delivery mode of MCP Events, the Model Context Protocol's Beta event extension. The client makes the request and holds it open as a long-lived request. The server then delivers events on it as notifications. Push is a good fit for local (stdio) servers and for clients that stay connected.